**A quick terminal check of an organization's tunnels**

Ravi is on call for an existing integration that reads his organization's MCP tunnels. Its output looks wrong, and he wants to see the raw answer from a terminal without running the application.

The integration uses the List Tunnels endpoint of the Anthropic Admin API, which curl can call directly:

```bash
curl https://api.anthropic.com/v1/organizations/tunnels \
    -H 'anthropic-version: 2026-10-21' \
    -H 'anthropic-beta: mcp-tunnels-2026-05-19' \
    -H "Authorization: Bearer $ANTHROPIC_API_KEY"
```

The request sends three headers: the API version, the `mcp-tunnels-2026-05-19` beta value and a bearer credential read from the `ANTHROPIC_API_KEY` environment variable. A 200 response holds the tunnels in `data` and a cursor in `next_page`.

This command suits debugging an existing setup during the migration window. `GET /v1/organizations/tunnels` is deprecated and will be removed afterwards, and new integrations should use `/v1/tunnels` on the Claude API instead.